A nightly job at an architecture practice publishes a building-specification plugin, then waits for its content scan. Last night it polled until morning because every scanned version kept reading `scan_unavailable`, the reason the Plugins API on Claude Platform gives when a scan could not run or its result is unavailable at the moment.

The re-checking needs a cutoff that the developer picks, such as 1 hour. What the job does at the cutoff depends on the plugin's history. If no version of the plugin has ever had a `pass` or `warn` scan, get a new scan then: upload the same files as a new version (for an organization-owned plugin in a `manual` marketplace), or use a retry in claude.ai if one is offered. If some version has had `pass` or `warn`, stop and try again later.